**The `name` field of the bash tool is fixed**

`name` is one of two required fields when declaring the Claude API bash tool, the client tool that lets Claude request shell commands. Its value must be `bash`, and no other string is allowed. The second required field is `type`, which carries the tool version. The current version is `bash_20250124`. Together they form the definition:

```json
{"type": "bash_20250124", "name": "bash"}
```

Neither field can be omitted.